**Handling an outlier in the re-measure**

Results come back from replaying test conversations after a repair to a Claude API harness, and one conversation looks much worse than before. Reverting on that alone is the wrong move, just as keeping a repair because one conversation improved would be. For preserved-thinking work on models such as Claude Haiku 5.5, where edits to earlier turns invalidate later `thinking` blocks, the decision draws on all the replayed conversations together. That full set is called the slice.